**`claude agents --cwd <path>` in Claude Code**

The `--cwd` flag for `claude agents` was added in Claude Code 2.1.141 on May 13, 2026:

```
claude agents --cwd <path>
```

It scoped the session list to the directory given as `<path>`. `claude agents` is the command that opens agent view, the list of Claude Code sessions introduced as a Research Preview in 2.1.139 (May 11, 2026).